128,000 tokens is as high as the output limit can be raised on Claude Sonnet 5.6. Raising it toward that figure is one remedy when the model hits the limit while still thinking and never gets to its answer, a risk that is greatest at `max` effort. Lowering `output_config.effort` in the Messages API request is the other remedy. Large limits call for a streamed response. The limit in question is `max_tokens` (`maxTokens` in Java and PHP, `MaxTokens` in C# and Go), and thinking tokens count toward it.